**Q: IP allowlist and MCP tunnels: which tokens does it cover?**

Connect tokens. A Claude Enterprise organization's IP allowlist applies to MCP tunnel connect tokens, so any tunnel install that uses a connect token needs an entry on the allowlist.

The token of a research preview tunnel is treated differently: the allowlist places no limit on where that token works. Two things follow. First, a research preview install that runs without an allowlist entry tells you nothing about whether an install with a connect token will work from the same place. Second, you can't count on the allowlist to restrict a research preview token. Review the allowlist before migrating from the research preview, and add an entry for each install that will use a connect token.